For accretion/dilution analysis of a merger or acquisition, Anthropic's anthropics/financial-services repository on GitHub provides a dedicated slash command in its Investment Banking plugin. That command is `/merger-model`, and the output it is meant to produce is an accretion/dilution merger model. Anyone who wants to read how it is defined can open the Markdown file in the plugin's `commands` folder:

```
plugins/vertical-plugins/investment-banking/commands/merger-model.md
```